**Q: As I understand it, getting Microsoft Purview sensitivity labels out of Claude's Compliance API takes no configuration, either in Claude or in Purview. Have I got that right?**

That's correct. Anthropic's Dec 9, 2026 changelog entry says of the beta: "There's nothing to turn on, and because labels come from each uploaded file itself, there's nothing to set up in Purview." The label arrives with the Word, Excel, PowerPoint, or PDF file that a member uploads to a chat or project, which is why the Purview side needs no setup. Access still has a condition: the feature is a beta for eligible Claude Enterprise organizations.